**Using a Claude Code cloud session while big downloads finish**

Some projects need downloads so large, such as model weights, that a Claude Code cloud setup script containing them overruns its time budget of about five minutes for building the environment cache. The goal is a session you can start working in without waiting for those files. To reach it, take the largest downloads out of the setup script and start them as background work from a different place: a SessionStart hook.